Refreshing a widget as the user changes places requires background location access, so iOS prompts the user to always allow location, a permission that iOS Settings lets them change whenever they want. In Claude app versions before 1.261218, enabling this behavior affects every location widget the user has; otherwise only the one widget is affected. For custom widgets in Claude for iOS, a beta feature for Pro, Max, and Ultra plans, the setting to turn on is "Update when you move."